**`DeletedSkillVersion` object (Claude API)**

`DeletedSkillVersion` is the object that the Claude API's Delete Skill Version endpoint (`DELETE /v1/skills/{skill_id}/versions/{version}`) returns. It has three fields: `type`, `skill_version_id` and `id`. A successful response has HTTP status 200 and this shape:

```json
{
  "id": "id",
  "skill_version_id": "skill_version_id",
  "type": "skill_version_deleted"
}
```

Of the three fields, `id` is deprecated in favor of `skill_version_id`, which always holds the same value.